An application built on `claude-haiku-5-5`, `claude-sonnet-5-5` or `claude-sonnet-5-6` uses a model for which the SDK's automatic retry of refusals is supported. The same holds for `claude-opus-5`, `claude-opus-5-5`, `claude-opus-5-6`, `claude-mythos-5`, `claude-mythos-5-1`, `claude-mythos-5-2`, `claude-fable-5`, `claude-fable-5-1` and `claude-fable-5-2`. These IDs make up the supported model list for client-side fallback, the beta middleware on Claude Platform that retries a refused request on the models a developer lists.